Six operations cover listing, adding and deleting the members and the targets of a Zoom Phone role, three for each. GET lists, POST adds and DELETE deletes, and every path contains the `roleId`. The Zoom Phone API inventory in the Zoom plugin of Anthropic's knowledge-work-plugins repository names them as follows.

```
GET    /phone/roles/{roleId}/members   ListRoleMembers
POST   /phone/roles/{roleId}/members   AddRoleMembers
DELETE /phone/roles/{roleId}/members   DelRoleMembers
GET    /phone/roles/{roleId}/targets   ListPhoneRoleTargets
POST   /phone/roles/{roleId}/targets   AddPhoneRoleTargets
DELETE /phone/roles/{roleId}/targets   DeletePhoneRoleTargets
```